The README of a board-game rules helper says that its Claude tooling is "all MIT". The project has a Python backend, a TypeScript web front end, a C# companion app, and release scripts that call the `ant` command-line tool. The maintainer is partway through upgrading and wants to know which parts of that sentence still hold.

The answer depends on the installed version. The Claude API SDKs and the `ant` CLI use the Apache License, Version 2.0 starting with the first releases that send API version `2026-10-21`:

| Component | First Apache 2.0 version |
| --- | --- |
| `ant` CLI | 2.0.0 |
| Python `anthropic` | 2.0.0 |
| TypeScript `@anthropic-ai/sdk` | 1.0.0 |
| C# `Anthropic` | 13.0.0 |

Anything older remains under the MIT License. If the Python backend already runs `anthropic` 2.0.0 while the C# app is still on v12, the README should list Apache 2.0 for the first and MIT for the second.